On a Linux host at a tree nursery wholesaler, a few containers started with Docker Compose let Claude call the plant-availability tools. The contractor now looking after them has notes that cover only a Kubernetes command for checking versions, and those notes don't fit this machine.

For a Claude Enterprise MCP tunnel on Docker Compose, the release is found through image digests, the `sha256:` identifiers of the images. Open the `.env` file in the deployment directory, read the digests there, and compare them with the digests published for each release.

For example, release 3.0.0 (December 15, 2026) listed this digest for the tunnel client image `tunnel-client` `v0.4.9`:

```
sha256:c2c8d7e0b49f5cd892d76e9912d87a7c543d929425637d7d2fa7a57d1444f94b
```

The proxy image `tunnel-gateway` has its own digest to match. The command `helm list -n mcp-tunnel` covers installs made with `helm`.